**Q: MCP server named `anthropic-skills`: tools work, but no prompts or skills listed in Claude Code. Bug?**

It is a deliberate change from Claude Code 2.1.282. In that release, MCP servers configured under the name `anthropic-skills` or `claude-ai` began listing no skills or prompts, while their tools kept working, which matches your symptoms. The fix given in the changelog is to rename the server in your MCP configuration, after which its skills and prompts are listed again.

Claude Code 2.1.283 reverted the change for servers named `claude-ai`, whose skills and prompts load again. That revert did not mention `anthropic-skills`, so rename yours.